**Q: How do I tell from a failed Claude Desktop EDR install event why it failed, and what should my alerting do with a reason I've never seen?**

Read two attributes on `lam_vm_edr_extension_install_failed`, the event for a failed EDR (endpoint detection and response) sensor install in Claude's VM. `edr_outcome_kind` says how the run ended: `switched_off`, `refused_host`, `refused_guest`, `script_failed` or `unknown`. `edr_outcome_reason` says why, within that kind; it is absent when Anthropic switched the integration off for every vendor. Every EDR install record, failed or completed, also carries user attribution identity. The set of reason values can grow as Claude Desktop changes, so have your alerting treat any unrecognized value as a failed install.